When an organization's AI security server gives no answer about a claude.ai upload, the outcome depends on the **Failure handling** setting, the same one that governs prompt checks. Upload requests also arrive at the endpoint that prompt checks use, with the same signing secret. Shadow mode, the rollout percentage and **Limit by role** affect them as well. This shared setup describes file checks, a part of Inference hooks that Claude Enterprise organizations have in beta.